**Question:** I've always used `str_replace_editor` as the text editor tool's name in the Claude Messages API. If I switch to a newer version, I only change the `type`, right?

**Answer:** No, the name changes too. Each text editor `type` in the `tools` array of `POST /v1/messages` is paired with a specific `name`. Only `text_editor_20250124` uses `str_replace_editor`. Both `text_editor_20250429` and `text_editor_20250728` use `str_replace_based_edit_tool`. The three valid pairs look like this:

```json
{"type": "text_editor_20250124", "name": "str_replace_editor"}
{"type": "text_editor_20250429", "name": "str_replace_based_edit_tool"}
{"type": "text_editor_20250728", "name": "str_replace_based_edit_tool"}
```

The name is how the model calls the tool and how the tool appears in `tool_use` blocks. If your code checks those blocks for `str_replace_editor`, update the check when you move from `text_editor_20250124` to either later version.